**Locating what a gateway alters in auto mode traffic**

To see which header value or field an LLM gateway drops or modifies for Claude Code auto mode, line up one request and its response as they look on the client side and on the upstream side. The gateway's logs from the tested session supply the material. Later entries can mislead, since after a failure the session may no longer include the field that the server-side checks use. The right entry is therefore the earliest request that reached the gateway carrying `safeguards`.